# Case Study: Two Sister Organizations Expand Claude on Google Cloud

A parent company and its subsidiary each have an Anthropic organization, and the two are linked together in the Verification Portal, where organizations request Anthropic's programs. Between them they have linked nine Google Cloud projects, meaning projects that they proved they administer so that their programs can apply there.

**The tenth project.** The subsidiary starts using Claude Models on Google Cloud (Google managed) in a new project, needs the same programs there, and will send user profile IDs from it. Both are reasons to link. This link fills the default of 10 accounts per cloud, which the two organizations share, so an eleventh project would meet "Account limit reached". The parent cannot also link this project, since an account belongs to one organization at a time.

**A platform added later.** The subsidiary then sets up Claude Models on Google Cloud (Anthropic managed) in that project. After checking for reasons to wait, it clicks **Refresh** on the portal's **Linked accounts** page. The project is reverified, and its new Claude Platform organization is linked to the subsidiary's, which the subsidiary cannot undo itself. The button is present because the project was linked with the "Link a cloud account" steps.

**A program request.** The subsidiary wants the Cyber Verification Program. The link supplies no approval, so it must be approved for that program, confirm that the platform offers it, and turn on access levels for the project. If it also uses Enterprise Frontier Safeguards (EFS), it reads the EFS-specific steps first, because they differ on some platforms.